To give Claude a bundle, a connector, a plugin, or instructions in one Slack channel, one workspace, or all of Slack, start from the page that belongs to that place. Adding things there is work for an Owner or a Claude Tag admin (a member with the Enterprise-plan **Claude Tag Admin** permission). Every such page is reached the same way: in Claude Tag admin settings, go to **Claude's access** and open the **Channels** tab.